**Four platforms, one release stage**

A developer comparing the Claude API, Amazon Bedrock, Claude Platform on AWS and Claude Models on Google Cloud (Anthropic managed) as a home for an agent will find Claude Managed Agents on all four. Release stage does not separate them, because every one of them offers it as a beta. The beta header that belongs to this product is `managed-agents-2026-04-01`.